A wedding photographer's assistant uploads thousands of raw images to an archive. The developer writes free-text replies such as "still uploading" or "upload broke" and wants a structured way to tell the API where the call stands.

On the Claude Messages API, that is the `status` field of a `tool_result` block, part of async tools (Claude Opus 4.8 and newer). It has three values:

| `status` | State of the call |
| --- | --- |
| `running` | Still running, and accepts more results |
| `completed` | Ended |
| `failed` | Ended with an error |

The upload's first result carries `running`, the only value that makes a call async, and the request then needs the wait tool (`wait_20261101`) in `tools`. A later block for the same call carries `completed` or `failed`. Wording alone doesn't work: a first result with no `status` is final, whatever its `content` says. In batch processing, a `tool_result` can't have `status` at all.